**We send Claude Code traffic through our own proxy using `ANTHROPIC_BASE_URL`. How do we get trace context onto those requests?**

Set `CLAUDE_CODE_PROPAGATE_TRACEPARENT` to `1`. It propagates W3C trace context when `ANTHROPIC_BASE_URL` points at a custom proxy.

```bash
export CLAUDE_CODE_PROPAGATE_TRACEPARENT="1"
claude
```

The propagation happens while tracing, a beta feature, is active. Claude Code then attaches the `traceparent` header to model requests from your conversation and from subagents, and also to `http` and `sse` MCP requests. Under those same conditions it exposes the context to some local commands, such as Bash, PowerShell, and hook commands, by setting the `TRACEPARENT` environment variable for them.